One client of a newsletter platform runs a live account and a staging account, and its agents must land in the right one. The developer also wants to know which token fields the client controls.

In a workload authorization grant, the short-lived JWT that identifies an agent in Claude Managed Agents (beta, available by request), the customer sets three claims:

* `nickname`: the agent's name, truncated to 64 characters. It might be absent, and it shouldn't drive authorization.
* `scope`: the scope configured on the customer's credential, if any.
* `aud_tenant`: the platform's own identifier for the customer's account, such as `acme-prod`, if the credential includes one.

`aud_tenant` solves the two-account problem. A server that uses it rejects grants without it, confirms that the account belongs to the customer identified by `iss` (the issuer URL), and issues the token for that account.